**Design note: what goes into a Claude Tag deal status or call brief**

Claude Tag, added to a channel as @Claude, builds its account answers from two inputs when a CRM is connected to the channel. One input is the CRM record. The other is what the team has said about the account in that channel.

**Outputs that use both inputs**

A deal status is the simplest case. The team working on the deal asks in its own channel, and the answer draws on the record and the conversation together.

A pre-call brief applies the same combination to call preparation. Claude Tag merges the CRM record and the team's channel discussion into a single brief. The brief is posted in a thread, so the person taking the call can ask follow-up questions beneath it.

**The limit on the CRM input**

An admin connects the CRM using a login, and that login sets the boundary. Claude Tag sees only the CRM data that the connected login can see. A customer that is visible to you in the CRM is unavailable to Claude Tag if the connected login cannot see it, and a status or brief cannot draw on that record.

**Checking the limit**

When Claude Tag cannot find a customer or record you expect, there are two steps in order. First ask `@Claude what can you access from this channel?` in the channel where the record was missing. After that, ask your admin to check the channel's CRM connection.